**A dashboard that reports four tokens for a long request**

Kofi tracks how much text his team's research assistant sends to Claude. After prompt caching was switched on, his chart dropped to almost nothing, although users still paste whole papers. His script reads only `input_tokens`.

Each Messages API response has a `usage` field with three token counts that together add up to all the text sent in the request:

- `cache_read_input_tokens` counts text read from the cache.
- `cache_creation_input_tokens` counts text written to the cache.
- `input_tokens` counts text that was not cached.

In an example turn, the three values are 14,050 read, 680 written and 4 not cached, so the request held 14,734 tokens. Kofi should sum all three for the full size. In the Python SDK, `print(response.usage)` displays them.